Hiding a repository's skills from an agent isn't possible through server settings in self-hosted Claude Managed Agents, because agents can always read them. What you can change is whether your server directs agents toward the skills in `.claude/skills`. The switch for that is `git.repository_skills`, and a value of `false` stops the server from pointing them out while leaving the skills open to reading.